**Q: Looking at the Admin keys page in the Claude Console, how do I make a key that can read organization metadata through the Compliance API?**

You can't do it from that page. A Console Admin API key (`sk-ant-admin01-...`) created on the Admin keys page can't hold the `read:compliance_org_data` scope, so it can't read organization metadata. Calls to the organizations, roles, groups, effective-settings or Security posture endpoints return a 403 `permission_error` with such a key.

Create a Compliance Access Key (`sk-ant-api01-...`) with `read:compliance_org_data` selected, and send that key in `x-api-key`. Select the scope during creation, because it can't be added later. A standalone Claude Console organization, meaning one with no parent organization, cannot create Compliance Access Keys, so this fix does not apply to it.